**Worked example: collecting memory from an old assistant before moving to Claude**

Priya is switching to Claude and wants her context to come along. Her first step happens in her current AI service, where she sends the prompt Anthropic recommends, written to gather all of her context in one chat:

```
I'm moving to another service and need to export my data. List every memory you have stored about me, as well as any context you've learned about me from past conversations. Output everything in a single code block so I can easily copy it. Format each entry as: [date saved, if available] - memory content. Make sure to cover all of the following — preserve my words verbatim where possible: Instructions I've given you about how to respond (tone, format, style, 'always do X', 'never do Y'). Personal details: name, location, job, family, interests. Projects, goals, and recurring topics. Tools, languages, and frameworks I use. Preferences and corrections I've made to your behavior. Any other stored context not covered above. Do not summarize, group, or omit any entries. After the code block, confirm whether that is the complete set or if any remain.
```

The prompt names six categories: response instructions, personal details, projects along with goals and recurring topics, tools along with languages and frameworks, preferences and corrections, and anything else stored. Priya sends it unchanged, although the wording can be customized to exclude sensitive information before importing into Claude.

The reply should be one code block of dated entries, where dates are available, followed by a statement about completeness. Priya reads that closing statement to learn whether any entries remain, then copies the block.

Her old service can generate files, so she also asks it to export the memory as a Markdown file and saves that copy for her records. The copied block is what she will paste into Claude's import flow. Those imports are experimental, and Claude may not always successfully incorporate imported memories.